`GET /v1/organizations/analytics/cost_report`, the legacy cost report for Claude Enterprise organizations (API key scope `read:analytics`), serves data that is typically refreshed every 4 hours. Reported values can still change after a refresh, as late events arrive and reconciliation runs. Revisions continue until about 7 days after the end of the calendar month in which the usage falls. Values for October 1, for example, can change until about November 7.